# Runbook review: a Docker Compose install of a Claude Enterprise MCP tunnel

A platform engineer submitted this draft runbook for connecting a private Model Context Protocol (MCP) server to claude.ai. The MCP tunnel stack is the set of containers that runs in the company's network and links the server to Anthropic.

```
1. Turn on Tunnels in claude.ai organization settings.
2. Deploy the stack on the Linux host.
3. Let setup create the certificates.
4. Verify: curl https://docs.abc123.tunnel.anthropic.com/mcp
```

**Step 1 can't be carried out.** Nobody in an organization can switch tunnels on in claude.ai. The feature is limited to the Claude Enterprise plan, and it becomes usable only once Anthropic grants the organization access, which you request from your Anthropic account team. Some compliance configurations, the HIPAA configuration among them, exclude tunnels, so the runbook should confirm eligibility first.

**Step 2 needs a tool named.** For a Linux host, the setup method is Docker Compose. Write that into the step.

**Step 3 hides a beta dependency.** The `setup` component creates the proxy's server certificate and the certificate authority (CA) that signs it. It relies on the tunnel certificate API, and that API is in beta. Only an install that brings its own certificates avoids it. The runbook should record which path the team chose.

**Step 4 is the wrong test.** A tunnel domain takes requests from Claude alone, so neither this `curl` command nor a browser visit tells you whether the tunnel works. Replace it with two steps: an Owner adds the connector under **Organization settings > Connectors**, and someone then tests a tool call from Claude.